Reviewing an analytical report next to the filings is possible in Claude, as long as that report already exists. No new report is generated, and court dockets are not updated automatically. Users who want an original document can open it through an Ex Parte link. These abilities and limits belong to the Ex Parte connector, a Claude marketplace plugin for Ex Parte Enterprise users researching U.S. patent litigation.